# Worked example: tracing a Python agent with a self-hosted sandbox

A team runs a Python service that calls the Messages API on Amazon Bedrock. It already uses SDK tracing, the Anthropic SDK feature that emits OpenTelemetry spans in the application. The team now plans a Managed Agents workload with a self-hosted sandbox, meaning its own sandbox runs the agent's tools, and it wants a span for each tool.

**Step 1: check the platform.** SDK tracing on Amazon Bedrock and Amazon Bedrock (bedrock-runtime) is listed for the Messages API only. On AWS, the offering that lists Managed Agents too is Claude Platform on AWS, so the team picks it. A team on Google Cloud would face the same split: Claude Models on Google Cloud (Anthropic managed) lists both APIs, and Claude Models on Google Cloud (Google managed) lists just the Messages API.

**Step 2: check the language.** In a self-hosted sandbox, the environment worker traces the tools that it runs in the Python, TypeScript, and Go SDKs. Python qualifies. The same three SDKs also trace each tool run by their session tool runner.

**Step 3: set up the worker.** The team configures SDK tracing in the process that runs the worker, and allows network traffic from the sandbox to its OpenTelemetry Collector.

**Result.** The worker emits a span for each tool that it runs and each request that it sends, grouped under one `anthropic.environment.work` span for each work item.